A GET request to `/v1/sessions/{session_id}/threads/{thread_id}/stream` opens the event stream for one thread of a Managed Agents session. The thread ID is followed immediately by `/stream`, which differs from the session-level stream at `/v1/sessions/{session_id}/events/stream`. In the Anthropic Rust SDK, the beta method that sends this thread-level request takes an `EventStreamParams` and is named `stream`, reached through `client.beta().sessions().threads().events()`.

```rust
// stream_params is an EventStreamParams
client.beta().sessions().threads().events().stream(stream_params).await
// EventStream<BetaManagedAgentsStreamSessionThreadEvents>
```